# Orientation for on-call engineers: reading the MCP tunnel proxy's settings

When a page arrives about an MCP tunnel on Claude Platform (research preview), three questions locate most of what matters in the proxy, the component that passes tunnel requests to upstream MCP servers.

**Where are the settings?** Ask how the proxy was deployed. Under Compose, open `/etc/mcp-gateway/config.yaml`. Under Helm, look at the rendered ConfigMap, whose contents come from the `gateway.config.*` values.

**What should be in there?** Four fields are always required. `listen_addr` gives the address and port to listen on, `tls.cert_file` and `tls.key_file` point to the server TLS certificate and private key, and `routes` maps hostnames or subdomains to upstream URLs. Two other fields are often absent because they have defaults:

| Field | Meaning | When unset |
| --- | --- | --- |
| `log_level` | Verbosity: `debug`, `info`, `warn` or `error` | `info` |
| `shutdown_timeout` | Wait for in-flight requests in a graceful shutdown | `30s` |

**Which upstream received a given request?** Take the hostname and repeat the proxy's lookup by hand. Check for a `routes` key identical to the full hostname. If there is none, remove the `tunnel_domain` suffix (the tunnel's base domain) and check for the leftover subdomain. An exact hostname key is consulted before a subdomain key.

Ignore the rest of the URL when tracing. Two requests with the same hostname and different paths go to the same upstream, and each path and query string is forwarded without modification.